Hana, a freelance developer building a booking form for a yoga studio, has installed a plugin that makes Claude repeat one task until it is finished. Now she is looking at an empty prompt line and needs to know what to type to get it going.

With the Ralph Loop plugin, an iterative session starts with the `/ralph-loop` command. The prompt comes next in quotation marks, followed by the options:

```
/ralph-loop "your prompt here" --max-iterations 10 --completion-promise "DONE"
```

Hana replaces the quoted placeholder with her description of the booking form task. The `--max-iterations 10` option sets the iteration limit at 10 rounds. The `--completion-promise "DONE"` option sets the completion promise, which is the text Claude outputs to end the loop. From there, the plugin re-feeds her prompt automatically between iterations.